Sample code copied into a knitting-pattern converter creates the Claude API client and reads an API key, but the company reaches Claude through its Google Cloud project. The developer wonders what to construct instead.

For Claude Models on Google Cloud (Anthropic managed), the Claude API run by Anthropic and reached through a Google Cloud project, the SDK client is `AnthropicGoogleCloud`. That is its name in Python and TypeScript; other languages use their own names. The client is in beta.

It does two jobs for her. It resolves her Google credentials, and it builds the base URL from three values: project, location, and workspace ID. The workspace URL has this shape:

```text
https://claude.googleapis.com/v1/projects/{project}/locations/global/workspaces/{workspace}/invoke
```

She replaces the sample's import and client constructor with the `AnthropicGoogleCloud` ones, and she doesn't assemble that address by hand.